After a nightly job was rerun, Mei-Ling, a data engineer at a logistics firm, found duplicate rows in the shipping report. She wants to know which checks a job like this should have.

Anthropic's Engineering plugin includes a testing-strategy skill that gives advice by component type, and for data pipelines it recommends three things: input validation, transformation correctness and idempotency tests. Input validation concerns the data that enters the pipeline. Transformation correctness concerns whether each step changes the data as intended. Idempotency means that running the same operation again gives the same result as running it once, which is the property that Mei-Ling's rerun lacked. To get a plan for her job, she can ask Claude "what tests do we need" for the shipping pipeline, since that phrase triggers the skill.